**Stopping `.mcpb` and `.dxt` servers inside plugins in Claude Desktop on 3P**

The way to stop servers that plugins ship as `.mcpb` or `.dxt` files depends on the version of Claude Desktop on third-party (3P). Devices older than 20.10192.0 rely on `isLocalDevMcpEnabled` or `allowedPluginMcpServers`, because the two desktop extension keys don't stop such files there. From 20.10192.0 on, either of two settings is enough, and both reach the organization's plugins as well. One is `isDesktopExtensionSignatureRequired` at `true`, which blocks even signed files in plugins. The other is an explicit `false` for `isDesktopExtensionEnabled`, as leaving it unset isn't sufficient.